The Files API and the `code_execution_20260120` tool together form the file approach in Anthropic's data-file question set, run August 19, 2026: the CSV is uploaded through the Files API and the model uses the code execution tool. The set has 25 aggregate questions over a 1,862-row slice of a public liquor-sales CSV. In the alternative, with the CSV placed in context, Claude Sonnet 5 got 6, 7, and 7 questions right over three runs, a mean of 26.7%. Those runs had thinking disabled, a 4,000-token output cap, and no prompt caching.